**Q: I'd like an audit of my theme without any edits. My understanding is that sc-theme-reviewer in the StoreConnect Agent Skills plugin leaves everything untouched. True?**

That is true. The `sc-theme-reviewer` agent in the StoreConnect Agent Skills plugin for Claude carries out a read-only audit of a StoreConnect storefront or theme, and the audit runs in a separate context. The plugin's description says that it "Follows `storeconnect-theme-review`, verifies findings against source, and changes nothing." The `storeconnect-theme-review` skill is the one that the `/sc-theme-review` command points to for its check catalog and severity rubric. Implementing theme work is the role of a different agent, `sc-theme-developer`.